The Richpanel AI connector for Claude offers 21 tools for the Richpanel helpdesk. Ten of them work on conversations and tags:

```
add_private_note
add_tags_to_conversation
remove_tags_from_conversation
assign_conversation
create_draft
create_tag
send_message
snooze_conversation
update_conversation
update_conversation_status
```

Three of the ten concern tags: `add_tags_to_conversation`, `remove_tags_from_conversation` and `create_tag`. The connector's remaining eleven tools are for lookup and analytics.